**I just installed the corporate-legal plugin and need a disclosure schedule. How do I call the skill for that, and what do I hand it?**

In the corporate-legal plugin from Anthropic's claude-for-legal repository, the command is:

```
/material-contract-schedule
```

Its argument is either a path to the purchase agreement or the agreement's Material Contract definition pasted in directly. The skill's argument hint reads:

```
[purchase agreement path, or paste the Material Contract definition]
```

The material-contract-schedule skill is also written to be used when someone says "build the contracts schedule", "disclosure schedule", "schedule 3.X" or "material contracts list", and more generally when disclosure schedules are being drafted.